When many routes lead to a good result, as in an open field free of hazards, a Skill author can point the way and trust Claude to find the best path. Code review is such a task. Plain written steps are enough: look at structure and organization, check for bugs or edge cases, propose readability and maintainability improvements, and confirm that project conventions are followed. Several valid approaches, context-dependent decisions and heuristic guidance are the signs that an Agent Skill should use this text-based style, known as high freedom.